**I keep second-guessing what I can put in `resource` for my MCP server. Is the bare hostname okay? What about ports and paths?**

A bare hostname is not valid, but ports and paths are. The OAuth `resource` parameter takes the MCP server's canonical URI, and the MCP authorization specification (version 2026-07-28) treats these as valid:

- `https://mcp.example.com/mcp`
- `https://mcp.example.com`
- `https://mcp.example.com:8443`
- `https://mcp.example.com/server/mcp`, when the path component is necessary to identify an individual MCP server

These two are invalid:

- `mcp.example.com`, because the scheme is missing
- `https://mcp.example.com#fragment`, because it contains a fragment